On-demand compaction, the Claude API beta that summarizes a conversation when the application sends the `compaction` parameter, supports these models:

- Fable: `claude-fable-5-2`, `claude-fable-5-1`, `claude-fable-5`
- Mythos: `claude-mythos-5-2`, `claude-mythos-5-1`, `claude-mythos-5`, `claude-mythos-preview`
- Opus: `claude-opus-5-6`, `claude-opus-5-5`, `claude-opus-5`, `claude-opus-4-8`, `claude-opus-4-7`, `claude-opus-4-6`
- Sonnet: `claude-sonnet-5-6`, `claude-sonnet-5-5`, `claude-sonnet-5`, `claude-sonnet-4-6`
- Haiku: `claude-haiku-5-5`

Requests to any of them need the `compact-2026-09-04` beta header to use the feature.